The currency and locale rule of Anthropic's Small Business plugin tells skills to read country, currency and financial year end from the ledger before asking the owner, whenever a ledger connector is live. It names the calls for each ledger:

- QuickBooks: `company_info`
- Xero: `get_organisation_info` and `get_organisation_financial_year`
- MYOB: `myob_get_financial_year_dates`
- NetSuite: `ns_getSubsidiaries`
- Zoho Books: `get_organization`

Because field names differ per connector, a skill pulls whatever the connector exposes and asks the owner only for the rest.